The Model Context Protocol (MCP) specification, revision 2026-07-28, standardizes two transports: stdio and Streamable HTTP. A transport is the binding that frames and delivers messages between an MCP client and server. These two are not the only options, since clients and servers are also allowed to implement custom transports. Protocol semantics stay identical across all of them.